**Design review: a proposed "Team lead" custom role for Claude Enterprise**

*Proposal:* one custom role with the User Management admin permission that lets team leads (1) promote colleagues to Admin, (2) switch on web search for the organization, (3) enable the new version of projects, (4) be limited to Slack and Google Drive, and (5) have that limit apply to the leads who currently hold the User role.

**Item 1: remove.** Admin permissions on a custom role can't grant or revoke the built-in Owner, Admin, or Primary Owner roles, and Owners are managed only by other Owners.

**Item 2: remove.** Enabling a capability at the organization level is governed separately from admin permissions. Ask an Owner or Primary Owner to turn it on; the role can then grant it to the leads.

**Item 3: not met as drafted.** A custom role that can manage members sees the Projects page in Organization settings as read-only, and so do Admins. Turning the new version of projects on or off, and choosing the roles that can use it, requires Owner access (Manage). That beta permission carries all of an Owner's admin permissions, which is far more than this role asks for elsewhere.

**Item 4: feasible, on a different tab.** The draft lists Slack and Google Drive as capabilities, but capabilities cover Claude's built-in features. Connected apps and services, and their tools, are controlled by connector permissions on the role editor's Connectors tab, next to Capabilities and Permissions.

**Item 5: needs a role change.** Connector permissions reach only members set to "Custom." Leads with the User role would still see every connector the organization has enabled, subject to the organization-wide tool policies. Anyone who is an Owner or Admin always sees every connector, in order to configure it.